**One event ID, two reply fields for Managed Agents custom tools**

Approving a custom tool call and returning its output both point at the same `event.id`, taken from the `agent.custom_tool_use` event in a Claude Managed Agents session. The key under which a Python client of the beta sessions API places that ID differs by reply. For the approval or denial, sent as `user.tool_confirmation`, the key is `tool_use_id`. For the output, sent as `user.custom_tool_result`, the key is `custom_tool_use_id`.